**Two tickets, and the order matters**

A parking garage operator is rolling out a permit support agent on a self-hosted Claude Managed Agents server. Model calls go through the company's gateway, which checks Microsoft Entra ID tokens, so the server uses `supplier: azure` in `inference.credentials`. The gateway's app registration requires an app role. Two tickets are open: one to deploy the server, and one asking the identity team to grant access. The developer plans to deploy first and let the grant arrive whenever it does.

The grant should come first. The token that the `azure` supplier gets is issued to the server's own Azure identity, so that identity is the one that needs the app role, and it should hold the role before the server starts. An assignment made later doesn't apply right away. It takes effect only when the server gets another token. The developer marks the deployment ticket as blocked by the role assignment.